**When Claude writes a cover letter with the grant-rfp-writer skill, does it just use a generic proposal tone?**

No. The drafting reference of the grant-rfp-writer skill, part of Anthropic's Small Business plugin, tells Claude to read the shared voice profile before writing this kind of text. That instruction covers three things: cover letters, question submissions, and any correspondence with a program officer, the funder's contact person. The stated purpose is that these pieces should "sound like the organization rather than a proposal shop." A question sent to the funder gets the same voice treatment as the cover letter does.